The APIs offered by a support ticketing system shape how Claude-based routing can be attached to it. Two companies with similar Claude classification scripts might integrate them differently because their ticketing systems provide different APIs. One might end up receiving webhook events from the system, and the other might fetch new tickets at scheduled times. Those available APIs are what the decision between push-based (webhook) and pull-based (scheduled) integration depends on.